Events like "a quality hold was raised" or "a work order was created" can be pushed to the plugin quickly through Make, Workato or Zapier when a system offers such an integration and its API cannot be reached. Bulk history should not travel this way. It goes to a scheduled export (Tier 7), since a nightly export does for free what the bridge charges the customer for per record, indefinitely. In Claude for Manufacturing's seven-tier access ladder, this event-oriented path is Tier 5, the Zapier or iPaaS bridge.